Lena manages software for a homeware retailer and keeps an inventory of what each integration adds to Claude. The marketing team has asked to connect its Omnisend account, and she needs the exact names of the tools involved for her records.

The Claude marketplace listing for Omnisend MCP names seven tools:

- `omnisend_create`
- `omnisend_delete`
- `omnisend_query`
- `omnisend_reference`
- `omnisend_search`
- `omnisend_tool_schema`
- `omnisend_update`

Every name starts with the prefix `omnisend_`, which makes the group easy to spot in her inventory. Omnisend MCP, which provides these seven tools, lets users create campaigns and automations, build segments and explore Omnisend data directly from Claude. Lena can copy the seven names into her records and check them against the Tools list at claude.com/marketplace/plugins/omnisend-mcp.